Wen runs Claude Code as an independent consultant, connected directly to the Anthropic API. She uses auto mode and wants to decide for herself whether the classifier that reviews Claude's actions runs on the server or locally.

Claude Code 2.1.281 gave her that control by making the `CLAUDE_CODE_AUTO_MODE_SERVER` environment variable also apply on a direct Anthropic API connection. A value of `1` opts in to the server-side auto mode classifier. A value of `0` opts out, and the local classifier then counts toward usage.

To opt in, she starts Claude Code like this:

```bash
CLAUDE_CODE_AUTO_MODE_SERVER=1 claude
```

To opt out, accepting that the local classifier counts toward her usage, she runs:

```bash
CLAUDE_CODE_AUTO_MODE_SERVER=0 claude
```